**My friend's Claude Academy search shows a little note about finding the most relevant pages, and mine doesn't. Mine also seems to need exact words. Why the difference?**

Your search is running on keywords only. The line "Search finds the most relevant pages for what you're looking for" appears under the box when Claude Academy matches pages by meaning, known as semantic search. If you don't see it while searching, your text isn't sent to the search service or to Google Cloud, and only keywords are matched.

One example of when this happens: you're signed in, and semantic search isn't available for your organization. Search also falls back to keywords when the service is unavailable.